**Can I link our AWS account in the Verification Portal as a test and just unlink it if something changes?**

Don't treat it as reversible. Once an AWS account or Google Cloud project is linked in Anthropic's Verification Portal, you have no way to unlink it on your own. The link can also take something away: access that Anthropic previously granted to that account or project, a data retention exemption for example, can end. Platforms link these accounts so that user profile IDs sent to Amazon Bedrock or Claude Models on Google Cloud (Google managed) are recognized. When the account or project already holds its own access, check with your Anthropic account team before you start.